To find the session IDs and run IDs of open workflow runs on a Docker Compose install of self-hosted Claude Managed Agents, change to the folder containing `docker-compose.yml`. These runs come from dynamic workflows, a beta feature. The binary path depends on architecture: `aarch64` maps to `linux_arm64`, and `x86_64` maps to `linux_amd64`. The following shell wrapper selects the path and calls `sched` with `runs`:

```bash
docker compose exec cma-server sh -ec '
  case "$(uname -m)" in x86_64) plat=linux_amd64 ;; aarch64) plat=linux_arm64 ;; esac
  exec "/opt/cma-server/bin/$plat/cma-server" sched -config /etc/cma-server/config.yaml runs'
```